**My TRES `getStatelessWalletsPositions` query came back with nothing. I passed wallet addresses and a platform but left off `application`. Could that be the cause?**

Yes, that matches the warning in the `tres-asset-balance-validation` skill of the TRES Finance plugin for Claude Code. The skill lists `application` as optional but recommended, then states that the query returns empty results without it, so it should always be specified. The parameter filters positions by protocol. Example values are `"aave-v3"`, `"verse"`, `"lido"`, `"merkl"`, `"uniswap-v4"`, `"sablier"`, `"ethena"`, `"stakewise"`, `"quickswap"`, `"steer"`, `"yieldnest"` and `"morphoblue"`. Add one, such as `application: "aave-v3"`, alongside the required `walletIdentifiers` and `platform`.